**Q: My understanding is that anyone at Brainlabs, even a media planner with no coding background, can pitch a new Claude automation without filing a request with engineering. Is that accurate?**

Yes. The media agency created a "suggest a skill" process that gives any employee a way to propose a new automation without going through engineering. Skills are the custom extensions to Claude in Brainlabs' Claude Cowork deployment, and existing ones are visible to everyone. "We've made all of them open," CTO Ben Vincent said in Anthropic's case study. "Anyone in the company can go in and read the details of any skill." To set the bar for quality, Brainlabs also established an org-wide skills guideline.